break-trace is the skill in the Fund Admin plugin for Claude that root-causes a reconciliation break, meaning an item on which the two sides of a reconciliation disagree. It starts at the break row and follows the audit trail back to the originating entry on each side. Having reached the source transaction or posting, it states what differs and why.